`prompts/06-post-parity.md` is the Claude Code Migration Kit prompt used after the Step 6 done-gate, the point at which behavior matching is complete. It burns down three kinds of deferred markers:

```
BUG(port)
TODO(port)
PERF(port)
```

Each fix is made as its own flagged change and is proved by a parity re-run.